**We're sponsoring a booth at Code with Claude. Are there conduct rules specific to us, and does Anthropic's own staff get more leeway?**

Sponsors are subject to the Code with Claude Code of Conduct, and one rule is called out for them in particular: sponsors and their staff must not use sexualized images, activities or other material at any conference-associated booth, session or event. Anthropic staff get no extra leeway, since they are held to the same standard as all other participants. The document also says Anthropic event organizers and staff will not use sexualized clothing, uniforms or costumes, or otherwise create a sexualized environment.